Running 0.17.0, an engineer for an airline crew-rostering agent reads only the notes labeled with her own version and is ready to edit the live configuration so that it's "already done" on update night.

Both moves go wrong for self-hosted Claude Managed Agents. The release-specific changes come in "From" lists that accumulate. She starts with the first one, "From 0.18.0", which covers the newest earlier release, and stops only after the one for the release she has installed.

The edits also have a set time and place. Unless an item says otherwise, they are made before the maintenance window and only in the new release's files. The running deployment's files stay untouched, because the old release doesn't start with a setting that it doesn't support.